**I figured plugins in someone's personal marketplace would show up redacted, or just as a name. How much can an admin actually see?**

They aren't trimmed down. In a Claude Enterprise organization, List Plugins (`GET /v1/organizations/plugins`) in the Claude API reports Plugins from members' personal plugin marketplaces at the same level of detail as the Plugins in the organization's own marketplaces. Access extends past the listing: the files of those personal Plugins can be downloaded through the version archive endpoint. Be aware that such downloads can be recorded on the Compliance API activity feed. The version archive endpoint's reference spells out when a download is recorded.